**Worked example: loading AI research papers as knowledge for a Claude RAG agent**

James Briggs's Claude Cookbook tutorial "Claude RAG agents with LangChain v1", published March 14, 2024, assembles a retrieval-augmented generation (RAG) agent in Python from LangChain v1, Claude (the language model), Voyage AI (embeddings) and Pinecone (retrieval). Its first task is finding knowledge for the agent to draw on, and this example follows that step.

The chosen data is version 2 of the AI ArXiv dataset, hosted on Hugging Face Datasets under two names. `jamescalam/ai-arxiv2` is the raw version. `jamescalam/ai-arxiv2-chunks` is already cut into pieces of text, and it is the one loaded here:

```python
from datasets import load_dataset
dataset = load_dataset("jamescalam/ai-arxiv2-chunks", split="train[:20000]")
dataset
```

The slice `train[:20000]` keeps the first 20,000 rows of the training split, and the output confirms it with `num_rows: 20000`. In the tutorial's run no `HF_TOKEN` secret existed, so a warning appeared and the download went ahead. Hugging Face authentication is recommended but optional for public datasets.

Inspecting `dataset[1]` shows what one row holds:

| Field | Value in row 1 |
|---|---|
| `doi` | `'2401.09350'` |
| `chunk-id` | `1` |
| `id` | `'2401.09350#1'` |
| `title` | `'Foundations of Vector Retrieval'` |
| `source` | `'http://arxiv.org/pdf/2401.09350'` |
| `authors` | `'Sebastian Bruch'` |
| `categories` | `'cs.DS, cs.IR'` |
| `published` | `'20240117'` |
| `updated` | `'20240117'` |

The passage of paper text itself is in `chunk`, and `summary` holds a short description of the whole paper.